Claude for Legal's README states that every output from its plugins is "a draft for attorney review — not legal advice, not a legal conclusion, not a substitute for a lawyer." A lawyer is expected to review and verify the work and to take professional responsibility for anything that goes out. In the README's account, the plugins make that review faster and do not replace it.